The Inspector V2 Working Group, which builds the redesigned Model Context Protocol (MCP) inspector, excludes three areas from its scope. The first is the core MCP specification. The second is MCP SDK maintenance, whether for TypeScript, Python or any other language SDK. The third is MCP server implementations. Its in-scope work centers on the `modelcontextprotocol/inspector` repository instead.